Sessions on a Claude Code self-hosted runner can start without host config and display a notice about it when the snapshot is held on the heap and exceeds 64 MiB. Heap storage with that limit is the `memory` mode of `--host-config-snapshot` (Claude Code v2.1.271 and newer). A runner ends up in it either because you chose it or because writing the default `disk` snapshot failed, a failure the runner logs before switching for that run. Self-hosted environments run Claude Code cloud sessions on your hosts as a Team and Enterprise public beta.